Before recommending a lineup, a fantasy football advisor checks injuries, matchups and weather. Its developer wants each result weighed before the next lookup, and wants users to see signs of life without reading raw reasoning.

Three thinking features on Claude Platform apply, and they differ in timing. Interleaved thinking has Claude think between tool calls, about each result, before it acts, so an injury report can shape the next lookup. Progress updates also come between tool calls: they are short notes that Claude writes, returned as text while the reasoning stays hidden. Thinking titles are streamed while Claude thinks, as short status lines that say what it is working on. The app can show titles during reasoning and add progress updates to the chat as lookups complete.